**Tunnel stack: serving more MCP servers while it runs**

The tunnel stack of a Claude Enterprise MCP tunnel holds the routes that lead to your MCP servers, and it needs at least one. To serve a further server, add a route to the running stack, and have an Owner or Primary Owner add a custom connector in claude.ai. When the route is already in place, only the connector is missing. The ceiling is 100 routes: beyond it, the tunnel client can't connect, and none of its routes work.